**Structure versus measurement: sorting a codebase for the Claude Haiku 5.5 tokenizer change**

Code that calls the Claude API holds two kinds of knowledge about the model. Structural knowledge covers how a request is laid out and how a response is read. Measured knowledge covers quantities in tokens, the pieces into which a model's tokenizer divides text. Upgrading from Claude Haiku 4.5 to Claude Haiku 5.5 replaces the tokenizer, and only the second kind is disturbed by that.

Claude Haiku 5.5 runs on the newer tokenizer that Claude 4.7 and later models also use. An unchanged input produces about 30 percent more tokens than it did on Claude Haiku 4.5, and the actual percentage moves with the content. The effect belongs to the tokenizer, so all models that use it show the same kind of increase over Claude Haiku 4.5.

| Item in the codebase | Kind | Effect of the tokenizer change |
| --- | --- | --- |
| Layout of `messages` | Structural | None |
| Response parsing | Structural | None |
| Stored prompt token counts | Measured | Recount |
| `max_tokens` values | Measured | Revisit |
| Cost estimates | Measured | Revisit |

The structural rows read "None" because request and response shapes do not depend on how text is tokenized. The table isolates one change, however. Claude Haiku 5.5 has separate breaking changes, such as the error returned for assistant message prefill, and those require edits of their own.

The measured rows share a cause: each number was derived from Claude Haiku 4.5's way of counting. A `max_tokens` setting carried over is still accepted, yet it deserves review, both because text takes more tokens and because thinking tokens on Claude Haiku 5.5 count toward that limit.